**The `external_key_id` path parameter**

`external_key_id` is the single path parameter of the Claude API's Validate External Key endpoint, which validates an external key config against the customer's KMS (key management service). It is a string that holds the ID of the External Key, and its maximum length is 2048. The value replaces the placeholder in the route:

```
POST /v1/organizations/external_keys/{external_key_id}/validate
```